Two values are enough to declare an OpenTelemetry destination with the Anthropic Terraform provider: where the collector is and which workspaces are covered. They go in `endpoint_url` and `workspaces`, the only required arguments, as in these lines with an example URL:

```terraform
endpoint_url = "https://gateway.example.com"
workspaces   = { all = {} }
```

Everything else can be omitted. A readable label of 1 to 255 characters goes in `display_name`, omitting `traces` leaves all trace settings at their defaults, and `betas`, `headers_wo` and `headers_wo_version` are optional too. The resource that takes these arguments is `anthropic_beta_telemetry_destination`.